**Worked Example: Comparing AWS and Azure Growth with Claude**

An analyst wants to see how the growth of AWS, Amazon's cloud business, compares with that of Azure. She uses Claude with financial data integrations and builds the analysis incrementally, which means retrieving data before analyzing it.

She begins by confirming access, since the comparison depends on segment-level figures:

> Can you retrieve segment data through Daloopa?

She could equally ask, "What S&P Global financial data can you access through Kensho?" Checks like these keep her from requesting an analysis that needs unavailable data, and they tell her which integration to name.

Three prompts follow, each sent after she has read the previous answer:

1. "First, retrieve Amazon's segment revenue for the last 8 quarters and show me what's available"
2. "Now calculate the growth rate for AWS specifically"
3. "Finally, compare AWS growth to Azure's growth over the same period"

Because retrieval comes first, any gap in the data shows up before it can affect a conclusion. The method is particularly useful for unfamiliar companies or sectors, where she may not know what data exists until she starts.

Her prompts also stay within the general guidelines for data volume. Detailed analysis should cover no more than 3-5 companies. Segment revenue is a specific line item, not an entire financial statement. Eight quarters is a range matched to the question, not all available history.

The sequence could be tightened further. Financial prompts to Claude should include company tickers, exact metric names, specific time periods and the desired output format, because Claude may otherwise return excess data or miss a critical metric. She has named the metric and the period, so she adds Amazon's ticker and states the format she wants.